The IP Allowlist API, which Anthropic announced in beta on Dec 9, 2026 for eligible Claude Enterprise and Claude Console organizations, has a suggested first step: reading the organization's current IP allowlist (its list of allowed IP addresses) through the Admin API. The request is:

```
GET /v1/organizations/ip_allowlist
```

It is sent with the beta header `admin-ip-allowlist-2026-10-22`. Anthropic points to the IP Allowlist API docs as the place that shows this call.